**Q: I'd like Claude to look at some screenshots through the API. How do I include them in a request, and which file types work?**

Encode each image as base64 and put it in an image content block inside the message content, meaning a content entry whose type is set to image. Four formats are supported: JPEG, PNG, GIF and WebP. A PNG screenshot qualifies, and a file in any other format would need converting to one of those four before you encode it. These details come from the Claude documentation used as the knowledge base in the Claude Cookbook guide "Retrieval augmented generation", so they describe Claude API image input as of that guide's publication on July 2, 2024.